**Delete User Profile (Claude API, beta)**

Delete User Profile is an endpoint in the beta section of the Claude API reference. It is called with the HTTP method DELETE on the path `/v1/user_profiles/{user_profile_id}`, and it removes the user profile whose ID appears in that path. A typical occasion for the call is an end customer closing their account. The order of steps matters: the application should stop sending the profile's ID first and issue the delete afterward.

```
DELETE /v1/user_profiles/{user_profile_id}
```